**Hooks in .claude/settings.json**

The user settings file `.claude/settings.json` takes Claude Code hooks in a direct format, according to the plugin-dev hook-development skill. Events appear at the top level, with no wrapper and no description field:

```json
{
  "PreToolUse": [...],
  "Stop": [...],
  "SessionStart": [...]
}
```

The skill adds that the same event structure must be wrapped in `{"hooks": {...}}` when it goes into a plugin's hooks.json.